Step 6, the final lever in an eval-driven search to reduce the cost of a Claude-powered app, covers multi-model topologies, meaning teams of models that divide a task among themselves. It comes after the caching health check, the prompt audit, the model×effort walk, the prompt climb, the re-probe of one cheaper cell and the joint confirm. Entry to Step 6 is gated by a task-shape preflight, a check of whether the task's shape suits a team at all. The usual outcome is that no topology is adopted.